A newsroom developer wants his main agent to hand background research to a specialist that has its own instructions, a narrower set of tools and a different model. The Claude Agent SDK for Python covers this with a sub-agent, a worker of the main agent, defined with `AgentDefinition`.

```python
from claude_agent_sdk import AgentDefinition

researcher = AgentDefinition(
    description="Delegate when a story needs background research",
    prompt="You are a research analyst. Summarize what the archive holds.",
    tools=["mcp__archive__search_articles"],
    model="haiku",
)
```

Each field has one job. `description` tells the orchestrator, meaning the main agent, when to delegate. `prompt` holds the sub-agent's instructions. `tools` is the allowlist for this agent, here a single custom tool named in the `mcp__<server_key>__<tool_name>` form. `model` is an optional override, so the developer can set `"haiku"` or omit the line.